**What props does `Raster` need? And what format is `cells`?**

The `Raster` element in a Claude Code mod draws a grid of colored cells in the terminal, and it takes four props:

* `key`, which identifies the element
* `columns` and `rows`, which give its size
* `cells`, a base64 string that packs every cell

`cells` isn't an array of strings or objects. Inside the packed string, each cell is three numbers in order: the character's code point, its color, and its background color. A grid of three columns and two rows therefore packs six cells of three numbers each.

Pick characters carefully, since each one has to be one cell wide, like the block character `█`. Apps other than the terminal have no `Raster`.